A two-person legal team at a construction company has linked its chat tool but has not yet been given access to its file storage. One of the lawyers asks where links to tools are set up and whether everything breaks when one is missing. In Anthropic's Legal Productivity Plugin, tool connections are configured in the file `.mcp.json`; MCP stands for Model Context Protocol, and the plugin reaches tools through MCP servers. On the second question, the plugin's README says that it "gracefully degrades when tools are unavailable", and that it will note gaps and suggest manual checks. By that account, the lawyer can begin working with the chat connection alone, watch for the gaps the plugin notes, and carry out the suggested checks by hand. Once storage access arrives, the connection goes into `.mcp.json`.